**`hf_hub_download` in the scArches guide**

`hf_hub_download`, imported from `huggingface_hub`, is the function that the scArches (single-cell architecture surgery) guide in the scvi-tools skill of Anthropic's bio-research plugin uses to fetch a public atlas model from the HuggingFace Model Hub. The `repo_id` value `"scvi-tools/model-name"` is only a placeholder and must be replaced with an actual repo. The returned value is passed to `scvi.model.SCANVI.load`.

```python
from huggingface_hub import hf_hub_download

model_dir = hf_hub_download(
    repo_id="scvi-tools/model-name",  # Replace with actual repo
    filename="model.pt",
    local_dir="./downloaded_model/"
)

atlas_model = scvi.model.SCANVI.load(model_dir)
```